Before shipping a feature that lets cyclists upload pictures of worn brake pads, the developer at a bike repair booking service spends an afternoon hunting for the switch that lets Claude look at photos. The service has two parts: a quick estimate that calls the Messages API, and a longer diagnostic assistant built on Claude Managed Agents. The developer assumes that each needs its own opt-in.

Neither does. Vision, Claude's ability to take images as input, is always on in the Messages API and always on in Managed Agents. For the estimate call, including an `image` content block is enough.

One related setting does exist. On the Claude API, Claude Platform on AWS, and Claude Models on Google Cloud (Anthropic managed), an organization admin can turn off **Allow images and PDFs by URL**. It is on by default and affects only `url` sources; base64 and `file_id` sources keep working.